**What does the `/brief` skill in Anthropic's legal plugin actually do?**

It generates contextual briefings for legal work. The skill is named `brief` and is defined in `legal/skills/brief/SKILL.md` in Anthropic's GitHub repository anthropics/knowledge-work-plugins, as part of the legal plugin for in-house legal teams. It supports three modes: a daily brief, a topic brief and an incident brief.

The skill carries an explicit warning about its limits. It assists with legal workflows but does not provide legal advice, and qualified legal professionals should review its briefings before anyone relies on them.